For Claude Managed Agents memory stores, Claude Platform on AWS carries two restrictions. First, a session that runs on a self-hosted environment can't attach a memory store. Second, a memory store call that sends `managed-agents-2026-04-01` together with `agent-memory-2026-07-22` returns a 400 error. The required beta header for memory store requests on this platform is `agent-memory-2026-07-22`. Memory stores, which give an agent memory that survives across sessions, are in beta there for all models.